**Q: What goes in the `members` table for the anthropics/healthcare fraud-detection skill?**

One row per person. In the skill's canonical claims schema, `bene_id` is the primary key, and four more fields are taken straight from the payer's member master: `dob`, `dod`, `sex` and `zip`. They don't all do the same job. The `dod` column, the date of death, drives the after-death check in detector D3, one of the skill's deterministic detectors. The other fields serve as context for adjudication and synthesis, the later stages in which Claude weighs the flagged findings. Coverage dates are kept elsewhere, in the separate `enrollment` table.